**Isn't the thinking prefix check basically prompt caching? If I change something early, I just miss the cache, don't I?**

The two are similar, but the consequence is different. With prompt caching, a change means a cache miss. With the prefix check on Claude models that have preserved thinking, such as Claude Fable 5.1, a change makes the thinking that comes after it invalid. The reason lies in what a thinking block contains: its reasoning is about exactly the content that stood before it, namely `system`, `tools`, and every earlier message. That content is called the block's prefix. Once the prefix is altered, the block holds reasoning about something that has since changed, and the request can fail.